Transcript warnings were added to Claude Code in version 2.1.217, released July 21, 2026. They covered two situations. One was transcript writes failing, for example because the disk was full. The other was session saving being off because of an inherited environment variable. The warnings replaced the earlier outcome, in which transcripts were lost silently.